**Reading a single setting from a Claude Code mod**

When a Claude Code mod needs one value, such as `spinnerTipsEnabled`, it can skip fetching the whole settings object, provided Claude Code is v2.1.304 or later. The lookup works for top-level keys spelled exactly; dotted paths into nested objects are not accepted as names. An unset key yields `undefined`, whether the mod looks in the merged settings or names a single source like `user`. The lookup is the `key` argument of `$.settings.read`, in the mods API that hooks receive as `$`.

```javascript
const tips = await $.settings.read({ key: 'spinnerTipsEnabled', source: 'user' })
if (tips === undefined) $.ui.toast('Not set in user settings')
```